A designer moving onto a new launch wants the items she follows starred in Linear, and last quarter's stars removed, without clicking through each one. In Linear's GraphQL API these stars are called favorites. The `linear-api` skill in Anthropic's claude-tag-plugins repository documents three operations for them. `favorites(first)` lists the user's starred issues, projects and other items. `favoriteCreate` stars an item, and `favoriteDelete(id)` unstars it. The create mutation takes one of five kinds of ID:

```
favoriteCreate(input: {issueId | projectId | cycleId | labelId | documentId})
```

So an issue, a project, a cycle, a label or a document can be starred. She lists her current favorites, calls `favoriteDelete` for the outdated ones, and calls `favoriteCreate` for the launch project and its documents.